After pushing plugin changes to a connected repository, a Claude Enterprise administrator may want to know whether the marketplace's latest synchronization worked. The marketplace object in the Plugins API answers with `success`, with `in_progress`, or with one of `failed_auth`, `failed_content`, `failed_limits` and `failed_transient`. A `null` answer says that no synchronization has been attempted so far, and for a marketplace with the `manual` source that never changes. The field holding this answer is `sync_status`.